The Terraform provider for Claude Platform shipped breaking changes in the release reported on December 15, 2026: some arguments and attributes became objects. Treating one of them as a string failed in two different ways.

| Mistake | Result |
|---|---|
| Setting it as a string | `terraform plan` stopped |
| Comparing it with a string | No error, but Terraform could change, destroy, or create resources |

The comparison was the dangerous case because nothing flagged it. The provider's changelog had the full list and the steps.